A project manager wants an AI to draw up his daily schedule without answering email on his behalf. He would like to see a full set of instructions first.

Claude Academy's made-up day-planner example shows a whole skill, a folder with a file of instructions. Typing "Plan my day." leads the AI to open day-planner/SKILL.md and follow it. Below the name and description lines, the body reads:

```markdown
# Day planner

## Steps

- Check my email for anything I need to do.
- Check my calendar for anything I need to do.
- Make one plan for the day, with a time for each thing.

## Keep in mind

- Put anything due today first.
- Say where each thing came from: email or calendar.
- Keep noon to 1:00 free for lunch.
- Don't reply to any email or change my calendar. Only make the plan.
```

The final rule covers his worry about replies.